**`headersHelper` and the trust dialog**

Claude Code executes a `headersHelper`, the setting that generates headers for a Model Context Protocol (MCP) server, as an arbitrary shell command. For a server in a project `.mcp.json` or at local scope, it therefore runs the helper only after you accept the trust dialog for the project directory the server is declared in. Trust granted to a parent folder doesn't count. Neither does the automatic trust that a `claude -p` or SDK session gets for hooks in settings files. This rule applies from v2.1.238.